A scheduled run of the morning plant pulse begins in a fresh session with no memory of earlier runs. That broke the pulse's former approach of comparing against "the prior report," since it could not read that page back. The claude-for-manufacturing plugin keeps the history in the dashboard's own database instead. Each site gets one row for each production day, written by the run that computed it, and all later runs read those rows when they draw the trend. That row is the pulse day record.